Reading the pixels of a captured frame in the Zoom Video SDK for Linux takes three plane buffers, from `GetYBuffer()`, `GetUBuffer()` and `GetVBuffer()`, plus the dimensions from `GetStreamWidth()` and `GetStreamHeight()`. An alpha plane is optional and comes from `GetAlphaBuffer()`. `GetRotation()` yields one of four values: 0, 90, 180 or 270. `GetTimeStamp()` and `IsLimitedI420()` round out the set shown in the Zoom plugin's Linux guide (anthropics/knowledge-work-plugins). The object carrying all of these is `YUVRawDataI420`, delivered to this callback:

```cpp
virtual void onRawDataFrameReceived(YUVRawDataI420* data) override { /* handle */ }
```